A Data and Safety Monitoring Board (DSMB), in the definition given by the clinical trial protocol template of Anthropic's anthropics/healthcare repository, is an independent group of experts that advises the funding National Institutes of Health (NIH) Institutes or Centers and the study investigators. It has two primary responsibilities. The first is to periodically review and evaluate accumulated study data for participant safety, study conduct and progress and, when appropriate, efficacy. The second is to make recommendations concerning the continuation, modification or termination of the trial.